**The data engineering backlog and Matillion's Maia**

Data engineering teams often cannot keep pace with the requests they receive. An executive who wants a dashboard, or an analyst who needs a new data source, may wait weeks or months. Anthropic's case study of Matillion, a data integration platform company, argued that generative AI adoption was adding to this load in two ways: data teams must build the pipelines that feed AI processes, and they must also handle the data those systems generate. Matillion built Maia, its Claude-powered AI assistant, in response to this bottleneck.

Maia changes who is able to do the work. It turns a plain-English description into a production-ready data pipeline, so a business analyst can self-serve infrastructure that once required a specialist engineer.

Pipeline creation is one of several jobs. With Claude, Matillion also translates legacy codebases automatically, moving existing ETL processes over without recreating them by hand. It performs autonomous data operations, ranging from sampling data to optimizing transformations, and it maintains and optimizes existing pipelines as requirements change.

Two customer results appear in the case study. For one customer, sophisticated data transformations that had taken 40 hours took 1 hour with Maia, which the case study reports as 40x faster pipeline creation. Ammad Baig, Director of Enterprise Data & AI Services at Precision Medicine Group, described his experience this way: "Maia handles everything from legacy ETL migrations to building production-ready pipelines at machine speed, with logic quality we can trust." He said it was accelerating the workflow while reducing manual overhead.